**Ending claude.ai account use in both Chat and the Code tab**

An organization that wants claude.ai accounts out of Claude Desktop entirely can't get there with Claude Code's managed settings alone. Listing only Claude Console organization IDs in `forceLoginOrgUUID` keeps local Code tab sessions from starting on a claude.ai account, yet Chat stays usable with it. Choosing `"console"` for `forceLoginMethod` leaves those local sessions available. The change that covers both applies to the entire app: a third-party deployment, abbreviated 3P, with Claude Console sign-in.